Five phases make up the setup path that Anthropic lays out for a nonprofit's Claude administrator, and they have a set sequence. The administrator starts with identity and sign-in, moves to data settings, handles features third, carries out launch fourth, and ends by bringing existing accounts into the organization. This ordering is taught in the webinar "Claude IT Setup for Nonprofits".